**Output shape and the choice of grader**

An eval of a Claude-powered application has to turn each output into a score or a pass/fail. The method depends on the *output space*, meaning the range of answers that could count as correct. A constrained space holds things like a number, a label from a closed set or structured data. An open-ended space holds free-form prose with many valid phrasings.

Consider a real-estate app on the Claude API with two steps. The first extracts bedrooms, price and address into JSON. The second writes a listing description. The extraction is constrained, so a programmatic check, such as schema validation or exact match, measures the answer itself. The description is open-ended. A substring check would be brittle there, so it needs a judge.

Cost settles the choice only among methods that truly measure the property the owner cares about. For extraction, the free check qualifies and wins. For the description, whether the text is appealing calls for judgment, and lower cost does not justify handing it to a script.

Shape also affects which *side-channel metrics* apply. These are per-case records that the runner can log next to the grade. Format adherence is meaningful when output is structured, so it suits the extraction step. Two other flags can be recorded on any case: whether the model refused, and whether it hit `max_tokens`. A low grade on a description is easier to interpret when the row shows that the output reached that limit.

Product limits complete the plan. Ask whether the flow has a hard ceiling, for instance "must answer in under 10 s". If agents wait on screen for the extraction, that ceiling makes latency a metric to track for it.